**The usage and cost endpoints share all their dimensions, so `group_by[]=token_type` should work on usage too, shouldn't it?**

That one is an exception. In the Usage and Cost Analytics API (beta), `GET /v1/organizations/analytics/cost` accepts the usage endpoint's dimensions and adds two of its own, `cost_type` and `token_type`. Neither exists on `GET /v1/organizations/analytics/usage`, which returns token counts by type.

On the cost endpoint, `group_by[]=cost_type` turns each row into one row per cost type, such as `tokens` or `web_search`. `group_by[]=token_type` divides token cost into one row per token type, such as `cache_read_input_tokens`. `group_by[]` normally takes up to five dimensions, but these two are exempt from that count, so you can add them to five others.